An operations lead at a courier company wants to see how delivery times spread out, whether distance relates to delay, and how a dozen route measurements relate to one another.

The data-visualization skill in the `data` plugin of Anthropic's knowledge-work-plugins repository treats the first question as a distribution and recommends a histogram. Its alternatives are a box plot when comparing groups, such as depots, along with violin plots and strip plots.

The other two questions concern correlation, and the skill's answer depends on the number of variables. With two variables, distance and delay, a scatter plot is best; a bubble chart adds a third variable as size. With many variables, the skill recommends a heatmap of the correlation matrix and lists a pair plot as the alternative.